An application that saves only an agent's ID has half of what it needs to pin sessions in Claude Managed Agents; the version number belongs in storage beside `agent_id`. The convenient moment to capture it is right after creating or updating the agent, since `agents.create()` and `agents.update()` both hand back `version`. For an agent that already exists, the newest number can be looked up by calling `GET /v1/agents/{id}` and reading `.version`.